`traces/<id>_rep<k>.json` is the transcript file that an eval runner writes for one case and repetition in the `/claude-api build-eval` workflow. It holds the Claude app's full conversation as a JSON list of turns with this shape, where `?` marks optional keys:

```
{role, content, thinking?, name?, attachments?}
```

`role` is one of `system`, `user`, `assistant`, `tool_call` or `tool_result`. Without trace files, the eval report offers no click-through and behavior can't be audited.